Linking an AWS account in Anthropic's Verification Portal, part of setting up zero data retention (ZDR) for your end customers on Amazon Bedrock, can go wrong in three ways. If the admin's 10 minutes ran out, request access in AWS again. If the account is linked to another organization, check whether that organization holds your user profiles: if so, request access again and sign in to it, and otherwise contact your Anthropic account team. If the portal doesn't show the terms, the account team is again the contact.